**Briefing: Buying Checkmarx Through the Claude Marketplace**

*What the product is.* Checkmarx is a platform for application security, listed on the Claude Marketplace under the heading "AI-native Application Security | Powered by Claude." Its purpose is to help teams catch vulnerabilities, put them in priority order, and repair them ahead of shipping code. The listing summarizes the offer this way: "Find, prioritize, and fix vulnerabilities faster, with Claude-powered agents built for security and engineering teams."

*Who uses it.* Two groups share the platform, security teams and development teams. Checkmarx One is the place where their work meets. It tracks the status of findings, of triage (the ranking of findings by risk), and of remediation (the fixing of vulnerabilities), so that neither group works from a different picture than the other.

*How much code it handles.* By the listing's account, the volume of code that Checkmarx scans comes to trillions of lines a year. The figure is stated for the platform as a whole.

*How to purchase it.* The Claude Marketplace offers Checkmarx for purchase. An organization that already holds an Anthropic commitment can apply that commitment to Checkmarx. This option depends on having an existing commitment in place. For organizations working out which route suits them, the listing says: "Contact our team to find the right path for your organization."